**The principle that separates MCP tools, resources, and prompts**

*Q: A tool can return a document and so can a resource. What's the actual dividing line between MCP tools, resources, and prompts?*

The line is who decides to use each one, which is how the MCP specification separates them. In Claude Code, Claude calls tools, a person attaches resources (data such as a document), and a person sends prompts (saved messages). When you design a server, put what Claude does and looks up into tools, and put what a person gives Claude into resources and prompts. One exception applies: Claude Code has built-in tools for listing and reading resources, so Claude can also find and read a resource without anyone attaching it.